**Q: Getting a 400 with `plugin_not_available` when updating a Claude Tag bundle's plugins. Cause?**

Your request adds a Plugin that is not available to your organization. The Claude API's beta Update Bundle Plugins endpoint for Claude Tag (`POST /v1/organizations/claude_tag/bundles/{bundle_id}/plugins`) sets two conditions on each Plugin that an update adds: it must be an identifier starting with `plugin_`, such as `plugin_01JyHfbRkZvD1gW7oTqXc3Ne`, and it must be available to the organization. Adding an unavailable one returns HTTP 400 with `plugin_not_available` in `error.details.error_code`.

Look at the entries of `plugin_ids` that are new to this Bundle. The availability requirement applies to additions, and a Plugin that the Bundle already holds can always be kept.